On a presentation specialist's screen, a chart keeps spilling out of the lower-right corner of a four-part company slide. The fsi-strip-profile skill, in the investment-banking plugin of Anthropic's anthropics/financial-services repository, gives coordinates that fit. It uses a 4:3 slide, 10 inches wide by 7.5 inches tall, and PptxGenJS, the JavaScript library it builds slides with, measures in inches. Both its horizontal bar example and its pie example sit in the bottom-right quadrant at `x: 5.0, y: 4.1, w: 4.5, h: 3.0`, below the quadrant's top edge at y 3.7. Labels are 10pt and the chart title is 12pt bold. The bar example's options include:

```javascript
x: 5.0, y: 4.1, w: 4.5, h: 3.0,
dataLabelFontSize: 10, catAxisLabelFontSize: 10, valAxisLabelFontSize: 10,
title: 'Revenue by Geography', titleFontSize: 12, titleBold: true
```

The pie example sets `dataLabelFontSize: 10` and `legendFontSize: 10`.